**If someone relabels a spreadsheet after uploading it to Claude, which label do I see?**

*Also, is it only Word files? Our team uploads all sorts.*

You see the label the file carried at upload. For Claude Enterprise organizations, the Compliance API can return Microsoft Purview Information Protection sensitivity labels (MIP labels, such as Confidential) for Word, Excel, PowerPoint, and PDF files that members upload to a claude.ai chat or project. The feature is in beta, and some organizations don't get it.

Anthropic reads each label out of the file itself, so you configure nothing in Microsoft Purview. That design has a side effect: a person with edit access to the file can alter or strip the label values before uploading it, so the values reflect whatever the file contained.